A developer who belongs to a Claude Console organization that already has the self-hosted offering signs in at https://platform.claude.com and switches to that organization. Someone with no such organization asks their Anthropic account team instead. These are the two routes to reach self-hosted Claude Managed Agents, for which access is granted on request.